Writing retained data and reading it back are split between two IAM roles on a customer-held Enterprise Frontier Safeguards (EFS) S3 bucket. The writer holds `s3:PutObject`, `s3:AbortMultipartUpload` and `s3:ListMultipartUploadParts` on `slab/` and `media/`. The reader holds `s3:GetObject`, `s3:GetObjectVersion`, `s3:ListBucket` and `s3:ListBucketVersions` for those folders plus `slab-manifest/`. Both sets of grants are mirrored under `safeguards-data/`. Anthropic's CloudFormation template names the writer `anthropic-efs-${RoleDigest}-ingest` (source identity `anthropic-efs-ingest`) and the reader `anthropic-efs-${RoleDigest}-read` (source identity `anthropic-efs-read`), with RoleDigest the stack's 20-character value.